A 413 `request_too_large` response from the first-party Claude API (`https://api.anthropic.com`) says that the request was bigger than the endpoint allows. The ceiling depends on the endpoint being called. Messages (`POST /v1/messages`) and Token Counting (`POST /v1/messages/count_tokens`) take requests of up to 128 MB. The Sessions, Agents, and Environments endpoints, which are in beta and serve Claude Managed Agents, stop at 32 MB. On seeing this error, compare the size of the failed request with the limit for that particular endpoint.